A new hire at a recipe-app company inherits the alerting setup from a teammate who left no notes. She needs to know which URLs receive Anthropic's notices about the organization, and whether each is still switched on.

Those URLs are organization webhook endpoints, a beta feature of the Claude API, and the Python SDK can list them. With an Admin API key in the `ANTHROPIC_API_KEY` environment variable, she runs:

```python
import anthropic

client = anthropic.Anthropic()

for endpoint in client.beta.organization.webhooks.list():
    print(endpoint.id, endpoint.url, endpoint.state)
```

The method is `client.beta.organization.webhooks.list()`, and the SDK adds the required `anthropic-beta: webhooks-2026-10-07` header itself. Each line shows an ID beginning with `wep_`, the destination URL, and a `state` of `enabled` or `disabled`. A `disabled` line deserves attention, because Anthropic doesn't notify anyone when it disables an endpoint.